**Q: Going manual for my Claude Platform MCP tunnel, no federation. What extra credentials do I need to gather?**

You need two items in addition to the tunnel ID (`tnl_...`) and tunnel domain that every MCP tunnel deployment uses. MCP tunnels are in research preview.

The first is the tunnel token, which your tunnel stack uses to dial in. Open the tunnel's detail page in the Claude Console and click the eye icon next to **Token** to reveal it. Treat the value as a secret.

The second is a CA certificate. Without programmatic access, you generate it yourself and register it on the tunnel. The token and your server certificate are then supplied to the tunnel stack as secrets when you deploy with Helm or Docker Compose.